A code reviewer flags the metadata key `example.com/-batch_` in Arjun's MCP client, and he wants to know what a well-formed key looks like.

In the Model Context Protocol (MCP) specification 2026-07-28, keys in `_meta`, the field for extra metadata, have an optional prefix and a name. A prefix must be dot-separated labels followed by a slash. Each label starts with a letter, ends with a letter or digit, and may hold letters, digits or hyphens inside. Prefixes should use reverse DNS notation: `com.example/` rather than `example.com/`.

The name, unless empty, must begin and end with an alphanumeric character (`[a-z0-9A-Z]`), and may contain hyphens, underscores, dots and alphanumerics in between.

Arjun's name breaks the rule by starting with a hyphen and ending with an underscore, and his prefix runs in the discouraged order. He renames the key `com.example/batch_id`.